A school-bus routing vendor wants its pipeline to add workspaces and service accounts on the Claude API without a stored key. Its engineer plans to take the existing keyless rule in Terraform and raise its scope to organization admin.

That change can't go through the API, so it doesn't belong in Anthropic's Terraform provider. A Workload Identity Federation rule's `oauth_scope`, the access that exchanged tokens receive, can only be `workspace:developer` or `workspace:inference` when set through the API. Rules with any other scope, `org:admin` included, are managed in the Claude Console.

The engineer creates the `org:admin` rule in the Claude Console. It must target a service account whose `organization_role` is `admin`, since the default, `developer`, isn't enough. Workspace-level rules stay in Terraform, with a line such as `oauth_scope = "workspace:developer"`.